**Claude Code v2.1.214 and unreadable folders in `~/.claude/projects`**

Claude Code v2.1.214 and later tolerate unreadable folders while scanning for saved transcripts. On earlier versions, a folder in `~/.claude/projects` that couldn't be read could make the scan miss a saved conversation. Attaching to the background session then produced the refusal "This session has no saved transcript", even though the session had finished a response. If that matches what you see on an older install, update to v2.1.214 or later.